**A Python tool asks for a file and Claude sends nothing**

If a Python tool on a Claude connector returns a dictionary with `"resultType": "input_required"` and an upload target, but no file ever arrives, the server class is one thing to check. Two classes turn such a dictionary into an ordinary tool result, which gives Claude no upload request to act on. They are `FastMCP` in `fastmcp` 4.0.10 and `MCPServer` in `mcp` 2.3.0. Receiving files through the experimental `io.modelcontextprotocol/files` extension calls for the low-level `Server` from `mcp.server.lowlevel`.